**With other tools I close tickets by hand after merging. In Claude Security, do I have to do that too, and what if the bug comes back?**

Claude tracks fixes for you. Clicking "Fix" on a finding opens Claude Code to repair that particular vulnerability. As code changes, Claude compares open findings with the changed code and marks them fixed once the fix lands, though you can also mark one fixed yourself. A fixed status isn't permanent: if Claude later finds the same issue again, the finding reopens automatically. Claude Security is a beta feature in Claude.ai for Claude Enterprise accounts.